**Q: Did Block already use Databricks before bringing Claude into the picture? I assumed so, but I'm new to this story.**

That assumption holds. Bradley Axen, Block's Principal Data and Machine Learning Engineer, said in Anthropic's case study that Block had worked with Databricks for years as its primary data engineering platform, using its Spark capabilities for data processing. The later step was to combine those capabilities with large language models and Block's internally built technology. Block had vast data resources and wanted to democratize access to them, meaning that employees across the organization could reach the data regardless of their technical background.